Alexa+, which Claude models help power, is able to take advantage of capabilities that Anthropic called "best in class." The example Anthropic gave was its advanced jailbreaking resistance, meaning resistance to attempts to get a model to bypass its safeguards. Anthropic said that this is consistent with its commitment to trust and safety. The "best in class" label is Anthropic's own description.